At a company building an IT help desk bot, a few tickets each week are declined by Claude Fable 5.2. An engineer currently pastes those tickets into a different model by hand, and she wants the second attempt to happen automatically.

Claude Platform calls this fallback: a refused request, which is one that returns `stop_reason: "refusal"`, gets retried on another model. Three routes exist for Claude Fable 5.2. She can use server-side fallback, add the SDK middleware, or write her own retry logic. Platform matters for the first route, since server-side fallback is a beta feature on the Claude API and on Claude Models on Google Cloud (Anthropic managed). If the bot runs on either of those, she can consider it. The SDK middleware and a custom retry are the remaining choices.